**Asked by a developer reviewing access:** I'm going through our Terraform and found an `anthropic_service_account` block with just a name and description. I think of these like API keys, so what access did creating it hand out?

**Answer:** Creating the account handed out no access. In Anthropic's Terraform provider on the Claude API, a service account is only an identity. Two other things decide what it can do. One is its workspace memberships, declared with `anthropic_workspace_service_account` resources. The other is the set of federation rules (`anthropic_federation_rule`) that target it, which let a workload such as a GitHub Actions run exchange its identity token for a short-lived token acting as the account. To review its access, look for every membership and every rule that references the account's ID.